A team adding observability to a Ruby service might wonder whether Claude API calls will appear in its traces. They can, on one condition: the application registers a tracer provider. With that in place, the Anthropic Ruby SDK emits a span whenever it sends a request, one span per request. The provider must be an OpenTelemetry tracer provider, because OpenTelemetry is what the SDK's tracing uses.